**Q: SDL2 errors with the Zoom Meeting SDK on Linux. Fix?**

Install the extra packages that the Zoom plugin's Meeting SDK Linux reference lists under "If SDL2 errors occur". That reference is part of the partner-built Zoom plugin for Claude in the anthropics/knowledge-work-plugins repository. For Ubuntu 22/23 it names three packages, libegl-mesa0, libsdl2-dev and g++-multilib:

```bash
apt-get install -y libegl-mesa0 libsdl2-dev g++-multilib
```

For CentOS 8/9 it names a single package, SDL2-devel:

```bash
sudo yum install -y SDL2-devel
```

Both commands are conditional steps for when SDL2 errors appear, placed after the regular dependencies in each distribution's list.